**We spent weeks learning how to set effort on Claude Opus 4.7. Do we have to start over for Claude Opus 4.8?**

No. The effort guidance for Claude Opus 4.7 applies to Claude Opus 4.8 as well. Effort is the Messages API setting (`output_config.effort`) that trades response thoroughness against token use.

On Claude Opus 4.8, coding and agentic use cases begin at `xhigh`. Most other workloads that depend on the model's intelligence run at `high`, which is also the API default.

Be careful with the two cheaper levels. Move a Claude Opus 4.8 workload to `medium` or `low` only after you have run your evals at that level and measured that quality holds. If you have no such measurement yet, stay at `high` or `xhigh` until you do.